**I'm used to APIs where I ask for page 2, page 3 and so on. Which parameter takes the page number when listing organization invites in the Claude API?**

None of them does. The List Invites endpoint (`GET /v1/organizations/invites`, beta organization API) pages with cursors, meaning object IDs that mark a position in the list. There are two cursor parameters, both optional strings. `after_id` returns the page of results immediately after the object whose ID you supply, and `before_id` returns the page immediately before it.

```bash
curl "https://api.anthropic.com/v1/organizations/invites?after_id=invite_015gWxCN9Hfg2QhZwTK7Mdeu" \
    -H 'anthropic-version: 2026-10-21' \
    -H "Authorization: Bearer $ANTHROPIC_API_KEY"
```

That request fetches the invites that directly follow the one named.